At a marketing agency, freelancers are full members of the Slack workspace but have no Claude account. The director wants the agency to stop paying for their private chats with Claude while employees keep theirs.

Claude Tag's restriction toggle fits. An Owner of the Claude organization goes to **Claude's access > Channels > Slack** (`claude.ai/admin-settings/claude-tag/channels/slack`), opens the **Advanced** tab and turns on the toggle under **Access**. It's labeled **Restrict to your organization** on the Team plan and **Restrict to roles with Claude Tag access** on Enterprise, where only members whose role grants the **Claude Tag in Slack** capability can then use Claude.

With the toggle on, DMs from members without a Claude account stop billing to the organization, including for those who have already started. The side effect is that those freelancers can't use Claude in channels either.